**Q: What comes out of the last stage of the Claude for Healthcare fraud-detection skill, after the findings have been judged?**

The third and final stage is called Synthesize, and it produces two things. The first is provider narratives. The second is novel leads that have been adversarially verified, such as cross-detector patterns, ownership rings and referral loops.

Synthesize follows Detect, which runs 22 deterministic detectors, and Adjudicate, where an LLM judges gray-area findings. Its stage snapshot is `synthesized.json`. Like everything else from this Anthropic plugin skill, the narratives and leads are indicators for human investigation, not a determination of fraud.